Once a night, an operations lead at a regional grocery chain needs an agent to write one report and finish. Her contractor quoted a web server, conversation storage and monitoring, which sounds like a lot for a single question.

The simplest Claude Agent SDK deployment is enough: an ephemeral container that runs the agent once on a prompt from an environment variable, prints the result and exits. It has no server, no sessions and no state. The Claude Cookbook guide "Hosting your agent" (May 22, 2026) calls this tier 1a and recommends it for "take input, produce output, stop" work such as invoice processing, nightly report generation, batch translation and one-off analysis. Its Python research agent runs like this, and she would supply her own prompt:

```bash
docker run --rm --env-file hosting/.env \
  -e PROMPT='What is the Claude Agent SDK, in one paragraph?' \
  research-agent
```